During an incident, the on-call engineer for a furniture retailer's shopping assistant tries to work around a broken encryption key by deleting the silent alert receiver and registering a fresh one. Neither call works, and even listing the receivers fails.

This is how organization webhooks (beta on the Claude API) behave while Anthropic can't use the default workspace's customer-managed encryption key. An endpoint depends on the key once the key encrypts any of its values. For those endpoints, deliveries of every event type fail, along with get and delete requests. List requests fail altogether if even one endpoint depends on the key. Create, update, and replace-secret requests usually fail for all endpoints, which blocks the replacement. The failed requests usually return `500`.

The engineer should restore Anthropic's use of the key, after which deliveries resume.